Accessibility can be considered from the beginning of a build or added at the end, and a design spec can lean toward what an interface does or toward how using it should feel. Builders are asked to consider where their own work fell on both counts after rebuilding a clinic app with AI and checking its accessibility. These two prompts make up the lesson reflection of the Claude Academy lesson "Discernment for user experience".